**Q: New to this. I've been asked to get Claude for Government running for my agency and look after it afterward. Where should I read up?**

Start with the Claude for Government documentation, which covers both setting up an agency's deployment and managing it. If you need help from Anthropic along the way, there is a separate, prioritized support path: a Claude for Government Desktop Org Admin or Tenant Admin clicks "Support" at the bottom of the Claude for Government admin portal to begin. Only those two roles can use that path, so if you hold neither, ask an Org Admin or Tenant Admin to send the request for you.